`"input_required"` is a task status in the Model Context Protocol (MCP) Tasks Extension, as accepted in SEP-2663 (created 2026-04-27, Final, with the current specification as the authority). A server sets it when a running task reaches a point where it needs input, such as an elicitation that asks the user for their name. The request itself is delivered on the client's next `tasks/get` poll, in the `inputRequests` field of the response. A client that sees this status reads `inputRequests` to find out what the server is asking for.